Producing a clinical trial protocol and choosing which research problem to pursue are two translational tasks that one Claude plugin addresses. For the first, the plugin's listing says it generates protocols that are FDA/NIH-compliant; for the second, it applies a systematic research problem selection framework. Both capabilities belong to Bio Research, a life sciences plugin in the Claude marketplace.